Before a filtered TRES Finance ledger link reaches the user, ten rules are meant to be checked and any failure corrected. One rule rejects a tab suffix or `?id=...` after the `/ledger` path. Another turns spaces into their encoded form, as with `Custom date` written `Custom%20date`. A further rule excludes any filter the user did not request. These belong to the validation checklist that forms Step 4 of tres-ledger-link, the URL-building skill in the TRES Finance plugin for Claude Code, which directs Claude to apply it to every link.